Ten cents per million input tokens and fifty cents per million output tokens ($0.10 and $0.50 USD) hold only while a prompt stays at or under 100,000 tokens. A longer prompt, such as a sublease agreement of 108,000 tokens, is charged five times as much on each side: $0.50 USD for a million input tokens and $2.50 USD for a million output tokens. This length-dependent billing belongs to Claude Haiku 5.5, and the higher tier is called its long-prompt prices.